# Troubleshooting: a subagent's text never appears as a preview

**Applies to:** multiagent sessions in Claude Managed Agents (beta, header `managed-agents-2026-04-01`).

**Symptom.** You opened `GET /v1/sessions/{session_id}/events/stream` with `event_deltas[]=agent.message`, the parameter that turns on incremental text previews. A subagent is working, yet none of its text shows up as `event_delta` events.

**Cause.** Previews follow the thread that a connection reads. The session-level stream previews the primary thread, and previews from a child thread are never cross-posted there.

**Fix.** Open the subagent's own stream. Each thread in a multiagent session has one, and it accepts `event_deltas[]` with the values that the session-level stream accepts: `agent.message` and `agent.thinking`.

First find the thread. A null `parent_thread_id` marks the primary thread, and any non-null value marks a child. In the Python SDK:

```python
child_thread = next(
    thread
    for thread in client.beta.sessions.threads.list(session.id)
    if thread.parent_thread_id is not None
)
```

Then connect to that thread's stream with the opt-in parameter.

**Follow-up symptom: a 404 on the thread URL.** Appending `/events/stream` to the thread path is an easy mistake by analogy with the session URL.

- Valid: `/v1/sessions/{session_id}/threads/{thread_id}/stream`
- Does not exist: `/v1/sessions/{session_id}/threads/{thread_id}/events/stream`

The `/events/stream` suffix belongs to the session level alone. If the path is right and the 404 persists, check the IDs and confirm that the request carries the managed-agents beta header, because the thread endpoints don't exist without it.